New Claude models bring a consequence for old ones: as safer and more capable versions launch, Anthropic retires earlier ones, and it does this on a regular basis. A developer who calls Claude through Claude Platform on AWS and learns that a model in use is on its way out needs to know what to adopt next. Recommended replacements are given together with all API deprecations on Anthropic's Model deprecations page.